**Q: What differences in foreign patent systems does the ip-legal infringement-triage skill call out?**

The `infringement-triage` skill in Anthropic's claude-for-legal repository lists four systems to which the US claim chart does not transfer. For Germany, it notes utility models (Gebrauchsmuster), the Schneidmesser/Kunststoffrohrteil questions for the doctrine of equivalents (DOE), and bifurcated validity/infringement proceedings. China's entry covers utility models (shiyong xinxing), CNIPA examination and different claim construction. Japan has utility models, JPO examination and a narrower doctrine of equivalents. For Europe's unified patent court, the skill points to UPC procedure as of 2023. When a non-US jurisdiction is in scope, Claude is to say that the infringement and validity calls need review specific to that jurisdiction.